**Decision Guide: How Much Freedom Should a Skill Give Claude?**

A skill is a package of instructions and resources that extends Claude's capabilities. The skill-creator skill in Anthropic's financial-services repository gives authors a principle called "Set Appropriate Degrees of Freedom": the level of specificity in a skill should match how fragile and how variable the task is. The guide pictures Claude exploring a path. On a narrow bridge with cliffs, specific guardrails are needed, which corresponds to low freedom. In an open field, many routes work, which corresponds to high freedom.

Check the task against the three levels below.

**Choose low freedom if any of these conditions holds:**
- The operations are fragile and error-prone.
- Consistency is critical.
- A specific sequence must be followed.

At this level, the guide recommends specific scripts with few parameters.

**Choose medium freedom if any of these conditions holds:**
- A preferred pattern exists.
- Some variation is acceptable.
- Configuration affects behavior.

The recommended form here is pseudocode, or scripts that take parameters.

**Choose high freedom if any of these conditions holds:**
- Multiple approaches are valid.
- Decisions depend on context.
- Heuristics guide the approach.

For these tasks, the guide recommends text-based instructions.

Each level in the skill-creator guide is tied to a format. Written instructions sit at the high-freedom end, parameterized scripts and pseudocode occupy the middle, and specific scripts with few parameters sit at the low-freedom end.